For Claude to connect ideas across several sources, those sources should sit together in one project. It also helps to upload every relevant document and file at the start, because broader context lets Claude give better assistance. Both habits are best practices for Claude projects that use retrieval augmented generation (RAG), the paid-plan feature offered on Pro, Max, Ultra, Team, and Enterprise.